**Raising a monthly cap from Python**

Five hundred thousand cents a month is written `"500000"` in the Spend Limits API, which takes monetary values as strings in minor units. To apply that cap to one Claude Enterprise member, pair it with a user scope and the plain string `"monthly"`. The result exposes the limit's `id` and its `amount`. The Python SDK method that accepts these values is `set`, under the beta `spend_limits` resource:

```python
client = anthropic.Anthropic()

raised = client.beta.organization.spend_limits.set(
    scope={"type": "user", "user_id": "user_01JkLmNoPq"},
    amount="500000",
    period="monthly",
)

print(raised.id, raised.amount)
```